**Searched facts in JSON, with no citations attached**

Consider an application that has Claude look up product details online and return them as schema-following fields. The call completes without an error and the JSON comes back, yet no citations accompany it. Nothing is misconfigured in that case. It is the expected outcome on the Claude API when web search is combined with JSON outputs, the structured outputs feature configured through `output_config.format`.